The SDK workers are the self-hosted Claude Managed Agents (beta) workers that ship in the Python, TypeScript and Go SDKs. They handle always-on polling, webhook triggering, sandbox per session, custom tools, and memory stores with configurable sync. Compared with the `ant` CLI worker, they add custom tools, webhook triggering, and control over how memory stores sync, so any one of those needs is a reason to pick them.